**Decision guide: changing the agent identity key in self-hosted Claude Managed Agents**

A self-hosted Claude Managed Agents server signs agent tokens with a private key, and receivers (MCP servers or gateways) verify them with public keys that you publish. How you replace the key depends on why you are replacing it.

| Question | Planned change | Leak |
|---|---|---|
| What do you publish? | The new key alongside the old one | A key set with only a new key |
| When do servers switch? | After every receiver has the new key | Right away, by restarting every server with the new key |
| What happens to the old key? | It stays published until its tokens expire | It stays out of `published_key_files` |

**If the change is planned,** the two keys overlap. The `published_key_files` setting is the one to use for keeping the old key published while its tokens are still valid.

**If the key has leaked,** there is no overlap. Clear your web host's cache as well, and verify that every server logs the ID of the new key as `signing_key_id`.

**If you use workload authorization grants,** the list of receivers is longer in either case. Each authorization server is on it, and so is the client registration for each `client_id` setting. Send each key set that you publish to the administrator of every authorization server.

**If you would rather not have the private key in a file,** two settings offer that. Choose `key_secret` to use your secret manager, or `kms_key` to use AWS KMS or Google Cloud KMS.